**Enabling effort for Opus 4.5 on Bedrock, Vertex AI or the gateway**

To use effort with Opus 4.5 in Claude Code on Bedrock, Vertex AI or the gateway, declare it through `CLAUDE_CODE_MODEL_CAPABILITIES`:

```
CLAUDE_CODE_MODEL_CAPABILITIES=claude-opus-4-5=effort
```

Apart from that case, effort is on by default. Because of that default, version 2.1.359 (January 5, 2027) dropped the older variable `CLAUDE_CODE_ALWAYS_ENABLE_EFFORT`, and configurations for Opus 4.5 on those platforms use the line above instead.